Sharp screenshots seemed like an advantage to the developer of an interior-design assistant, who runs its browser on a very high-resolution display so that Claude can judge fabric textures on furniture sites. The first capture sent back brings an `invalid_request_error`.

The assistant uses the browser use tool (`browser_toolset_20260801`), a client toolset: Claude requests actions such as `screenshot`, and the application's own code, the executor, performs them and answers with a `tool_result`. The developer expected the Claude API to shrink a large picture on arrival. For toolset images it does no downscaling, and an `image` that exceeds the chosen model's image size limits gets the request rejected before Claude runs.

The resize step belongs in the executor, between capturing the screenshot and building the `tool_result`. It should also allow for the stricter per-image limit that applies once a request holds more than 20 images.